Faster but not cheaper: that is the result of keeping thinking text out of a streamed Claude API response. With no thinking text sent first, the answer can begin earlier. The developer nevertheless pays for all of Claude's thinking, whichever `display` value is selected. The setting that produces this earlier start is thinking `display` with the value `"omitted"`.